`client.post` in the Anthropic TypeScript SDK takes a path and an options object, and sends a request to an endpoint that the library's typed methods don't cover. `client.get` and methods for other HTTP verbs are available for the same purpose. Options configured on the client, retries included, are respected for these calls to undocumented endpoints.

```typescript
await client.post("/some/path", {
  body: { some_prop: "foo" },
  query: { some_query_arg: "bar" }
});
```